Halfway through November, an admin labels the Office move project with `cost_code` set to `CC-4410`. The usage from the first half of the month won't appear under `CC-4410` in a Usage and Cost Analytics API report, because the claude.ai project had no value when that usage happened. Only usage from the time of labeling onward counts toward the code. The label is a project tag, applied in claude.ai or through the Admin API, and reporting on it is a beta feature for Claude Enterprise organizations.